Marcus pressed `←` to move his Claude Code session to the background and, in the same moment, typed a quick follow-up asking Claude to update the changelog. Later he checks the session and the request was never acted on. He doesn't want to retype it from memory.

Some input doesn't survive the move. A prompt or `!` shell command entered as the session moves to the background stops or isn't sent. The same holds for a prompt that is still waiting on hooks at that point.

The text can be recovered. In agent view, the research-preview screen that lists background sessions, Marcus selects the session's row and presses `Enter` to open it. At its prompt he presses `↑` to bring the text back, then sends it again.